A procurement officer at a construction firm is often asked which company cards exist and which ones staff have asked for. The records are in Navan, and she wonders what Claude could look up for her.

Six admin card tools appear on the Navan plugin's listing in the Claude marketplace. They form three pairs, each with a search tool and a read tool:

```
expense___admin_searchCards
expense___admin_readCard
expense___admin_searchPurchaseCards
expense___admin_readPurchaseCard
expense___admin_searchPurchaseCardRequests
expense___admin_readPurchaseCardRequest
```

The first pair is named for cards, the second for purchase cards and the third for purchase card requests. Her question about what staff have asked for matches the third pair by name. The listing's description also counts cards among the things users can query and analyze via Claude.